**I only want to rename one of my Claude Managed Agents deployments. Do I have to fetch the whole thing and send every field back so nothing gets wiped?**

No. Every body parameter of the Update Deployment endpoint, `POST /v1/deployments/{deployment_id}`, is optional, and any field you omit keeps its current value. A body containing only `name` renames the deployment and touches nothing else:

```json
{"name": "Daily order report"}
```

The fields you can send are `agent`, `async_tools`, `budget`, `description`, `environment_id`, `initial_events`, `metadata`, `name`, `resources`, `schedule` and `vault_ids`. The endpoint is part of the Managed Agents beta, called with the header `anthropic-beta: managed-agents-2026-04-01`.